`"drop_block"`, like removing thinking by hand, affects the thinking of a kept turn and leaves the turn itself in the conversation. Both are Claude API remedies for the case where client code summarized or cut earlier messages on a model with preserved thinking, causing the remaining thinking to fail the prefix check (the test that earlier history is unchanged). A model such as Claude Opus 5.6 goes on reading that turn afterward, only without the reasoning that was attached to it.